**`phases` lists a plan, not a contract**

`phases` in `workflow_run.created` lists the named stages that a workflow declares in Claude Managed Agents (beta). During the run, phases execute one at a time, in that order, each at most once, but the API doesn't guarantee this. Client code therefore needs to handle more than one open phase, a phase that isn't in `phases`, and a listed phase that never starts. The last case can occur even in a run that completes.